**Advanced settings of a Claude Tag domain entry**

**Advanced**, in Claude Tag's **Add a domain** dialog, sets the HTTP methods that a domain entry (a hostname allowlisted without a credential) permits. It's **Read-only** unless changed, which means `GET`, `HEAD`, and `OPTIONS`. A host needing other methods requires **All methods** or **Custom**; examples are the `POST` requests that an MCP server or `git clone` sends. To allow only some paths on the host, the admin enters regular expressions such as `^/api/` under **Path patterns (optional)**.